A youth football coach needs a way to record who is driving which players to away matches. Nothing off the shelf fits, he can't program, and he knows his first idea of the layout will be wrong and need fixing.

Caffeine, a connector for Claude, is presented as "a no-code way to create custom software on demand, for you or your AI agent." No-code means he writes none of the program himself. According to the listing, an app can be created in one message and refined just by chatting. The coach could describe the carpool app in a single message, look at the result, and then ask for changes in further messages, such as grouping drivers by match date. The same on-demand route is offered for a person's AI agent.